**Q: Pages 2 through 5 of the earnings-analysis skill's report are tables and text only, right? No charts until valuation?**

That's mistaken: both two-page spreads call for embedded charts. The report template of the earnings-analysis skill in anthropics/financial-services asks for 2-3 charts on pages 2-3, the Detailed Results Analysis: quarterly revenue progression (Chart 1), quarterly EPS progression (Chart 2) and margin trends (Chart 3). It asks for another 2-3 on pages 4-5, Key Metrics & Guidance: key metrics trends (Chart 4), a guidance vs. Street comparison (Chart 5) and revenue by segment or geography (Chart 6). These charts sit alongside the revenue, margin, operating metrics and guidance tables on the same pages.